**Timeline: how the Model Context Protocol came about**

*Before the protocol.* Connecting a large language model (LLM) to an application or database meant writing custom code for that one system. Google Drive, Slack and Figma, for example, each needed a separate integration.

*The idea.* At Anthropic, David Soria Parra grew frustrated with constantly copying code between Claude Desktop and his Integrated Development Environment (IDE). He recognized the situation as a classic M×N problem, one in which multiple applications need multiple integrations, and he pitched building a protocol to Justin Spahr-Summers.

*The design.* The two created the Model Context Protocol (MCP) together and based its design on the popular Language Server Protocol. The result was a single, standardized format for connecting tools to Claude and other AI applications.

*November 2024.* David Soria Parra and Justin Spahr-Summers open-sourced MCP with Anthropic's support. The stated aim was to ensure that the entire AI ecosystem could benefit.

*October 31, 2025.* Anthropic published the article "What is Model Context Protocol? Connect AI to your world." It opened with the argument that AI models are only as good as the context provided to them. People typically supply that context by copying and pasting from one tab to another, the article said, whether they are editing a document in Google Drive, replying to a thread in Slack or updating code in an IDE. It called this process slow and manual, warned that it risks leaving out important context, and presented MCP as the solution.